**Q: Unscoped key, Go SDK. Does the workspace id go in `MessageNewParams`?**

It goes on the client, as a header. When your Claude API key is not scoped to one workspace, initialize the Go SDK client with `option.WithHeader`, giving the header name `anthropic-workspace-id` and your workspace id as the value:

```go
import (
    "github.com/anthropics/anthropic-sdk-go/v2"
    "github.com/anthropics/anthropic-sdk-go/v2/option"
)

client := anthropic.NewClient(option.WithHeader("anthropic-workspace-id", "wrkspc_..."))
```

Replace `"wrkspc_..."` with the real id. The header identifies the workspace and is separate from the key itself. `anthropic.MessageNewParams`, the struct passed to `client.Messages.New`, keeps its usual request fields such as `Model`, `MaxTokens` and `Messages`. Remember the second import, because client options are in the `option` package.